To keep its sales teams informed in real time, Anthropic built Slack notifications that report when a customer creates a new Anthropic organization. A second piece of automation, from an engineer in Revenue Operations, sends personalized account alert emails containing charts and insights drawn from first-party usage data in Databricks. Anthropic says both the email systems and the quickly developed Slack alerts came out of work with Claude Code.